**Server certificate type in a Claude Enterprise MCP tunnel correction**

The server certificate type of a Claude Enterprise MCP tunnel install selects the procedure for deploying a corrected domain or ID. There are two types: a certificate that you supply yourself, and a certificate that the tunnel's setup component issues. Each type has its own steps, and you carry out only the steps for your type. Both procedures end with a tool call that tests the tunnel. For a research preview tunnel, the procedure applies only on release 3.0.0 or later.